# Textbook passage: why Claude's reply is a list of blocks

A request to Claude's Messages API can be as small as three fields. `model` names the model, such as `"claude-opus-5-6"`. `max_tokens` is a number, such as `1000`. `messages` is an array whose objects each pair a `role`, such as `"user"`, with a `content` string.

The word `content` appears in the reply too, but in a different shape. In that request it is a string. In the response it is an array of blocks, and Claude's words are the `text` value of a block whose `type` is `"text"`:

```json
{
  "model": "claude-opus-5-6",
  "id": "msg_013mHbppMPd2PrVJzGMZPt2D",
  "type": "message",
  "role": "assistant",
  "content": [{ "type": "text", "text": "..." }],
  "stop_reason": "end_turn",
  "stop_sequence": null,
  "stop_details": null,
  "usage": { "input_tokens": 21, "output_tokens": 305 }
}
```

Note that `type` occurs at two levels. The outer object has `"message"`, and the block has `"text"`. The outer object also carries the `"assistant"` role, the model name and an identifier prefixed with `msg_`.

The remaining fields describe the exchange. Token counts are nested under `usage`, as `input_tokens` and `output_tokens`. The three stop fields sit at the top level. Here `stop_reason` is `"end_turn"`, and `stop_sequence` and `stop_details` are `null`.

Code written with the Anthropic Python SDK follows the same structure, looping over the blocks and printing the text ones:

```python
import anthropic

client = anthropic.Anthropic()

message = client.messages.create(
    model="claude-opus-5-6",
    max_tokens=1000,
    messages=[{"role": "user", "content": "How do tides form?"}],
)

for block in message.content:
    if block.type == "text":
        print(block.text)
```